Waiting clears some plugin-creation conflicts in a Claude Enterprise organization and does nothing for others. A same-name upload running against the same marketplace, or a name held by a plugin the Plugins API does not list, calls for retries with backoff, then a new manifest `name` once the conflict outlasts a few minutes. `POST /v1/organizations/plugins` marks that case as a `409` lacking `error_code`. A clash between an organization skill and a skill in a plugin headed for the library marketplace needs an edit: rename yours or remove the organization skill in claude.ai. That `409` is `skill_name_taken`.